**HTTP 409 when creating a federation issuer**

A 409 response comes back from the Claude API's Create Federation Issuer endpoint (`POST /v1/organizations/federation_issuers`) when the requested slug duplicates one in the same organization. Each OIDC issuer registered for workload identity federation needs its own admin-chosen slug, such as `github-actions`, built from lowercase letters, digits and hyphens, with at least 1 and at most 255 characters. The body parameter that carries this slug is `name`.